Developers who prefer to work from a terminal or a command-line tool have two routes to the coding agent harness of one Claude Marketplace partner: an AI-native terminal and an Agent CLI. Both belong to Warp, whose listing mentions them as additional ways to reach its harness alongside the open platform it offers for building and running cloud software factories.